**Hosts, paths and locations for Claude on Google Cloud**

Claude reaches a Google Cloud project through one of two offerings, and each has its own geography. Claude Models on Google Cloud (Google managed) is part of Google Cloud's Agent Platform and gives you a choice among a global endpoint, a multi-region endpoint and a regional endpoint. Four host forms belong to it:

```
aiplatform.googleapis.com
aiplatform.us.rep.googleapis.com
aiplatform.eu.rep.googleapis.com
{region}-aiplatform.googleapis.com
```

Claude Models on Google Cloud (Anthropic managed) has one location value, `global`, and its traffic goes to `claude.googleapis.com`.

Because the hosts do not overlap, the first part of a URL is enough to classify a call. Any of the four Agent Platform hosts marks the Google managed offering, and `claude.googleapis.com` marks the Anthropic managed one. A third case exists: a program that sends an API key to `api.anthropic.com` is outside both offerings.

Whichever Agent Platform host you pick, the remainder of a Google managed request follows one pattern. The path carries the model, in the segment `.../publishers/anthropic/models/{model}`, and closes with a suffix. That suffix is `:rawPredict`, or `:streamRawPredict` when the response should stream, since streaming has an endpoint of its own on this offering. The version travels inside the request body, in a field named `anthropic_version`.

Location is only one input when you compare the offerings. Support for an individual Claude feature is another, and it is recorded per feature. Open the feature's page from the Features overview and read its Availability section, where every offering that supports the feature is named. A team that wants a regional endpoint should therefore confirm that the Google managed offering is named there for each feature it plans to use.